`depth` and `workers_polling` diagnose a session that stays queued in self-hosted Claude Managed Agents (beta). The first counts items waiting to be claimed; the second counts workers that polled in the last 30 seconds. A stuck session means no worker is claiming work, and it waits rather than failing. Run this Python outside the worker host with your organization API key:

```python
import os

import anthropic

client = anthropic.Anthropic()

stats = client.beta.environments.work.stats(os.environ["ANTHROPIC_ENVIRONMENT_ID"])
print(stats.depth, stats.workers_polling)
```